**Honestly, the appeal for me is not having to read 200 contracts. Can I treat the grid from the corporate-legal tabular-review skill as finished and skip the documents?**

You can't. The `tabular-review` skill, found in the `corporate-legal` plugin of Anthropic's `anthropics/claude-for-legal` repository, states that it is not a replacement for a human reading the document. It describes every cell it produces as a "lead that needs verification", not a finding. In the skill's words, the output "is designed to make verification fast, not to skip it." Each cell is traceable to the exact words in the document it came from, which gives the reviewer the text to check the answer against, and the closing summary repeats that every cell is a lead.